**Passing environment variables to Claude Code Action**

Environment variables were given to Claude Code Action v0.x through `claude_env`, with one name and value per line:

```yaml
- uses: anthropics/claude-code-action@beta
  with:
    claude_env: |
      NODE_ENV: test
      CI: true
```

That input is deprecated in v1.0. The same variables are now written as keys of a JSON object named `env`, for example `{"env": {"NODE_ENV": "test", "CI": "true"}}`, and the JSON is supplied through the input that the migration guide names as the replacement, `settings`.